A small team runs a chatbot that answers gym members' questions about class schedules. Its standing instructions come to about 300 tokens, and the developer hopes to pay the cheaper reuse rate for them on Claude Sonnet 5.5, since they repeat on every call.

The relevant feature is prompt caching, where repeated prompt content is written to a cache and later read at a lower price. On Claude Sonnet 5.5, the minimum cacheable prompt length is 512 tokens. At roughly 300 tokens, the gym's instructions fall below that floor and are too short to cache.

If the repeated content grows to 512 tokens or more, for example once the weekly timetable is included, it meets the minimum. Claude Sonnet 5.5 then charges $2.50/MTok for a 5-minute cache write and $0.10/MTok for a cache read, against $2/MTok for ordinary input.